After a Managed Agents deployment has been paused automatically, the triggering error is described by one of 14 variants, and it matches the failed run's `error.type`. Three of the variants are `BetaManagedAgentsEnvironmentArchivedDeploymentPausedReasonErrorObject` for an archived environment, `BetaManagedAgentsAgentArchivedDeploymentPausedReasonErrorObject` for an archived agent, and `BetaManagedAgentsEnvironmentNotFoundDeploymentPausedReasonErrorObject` for an environment that was not found. Eleven more complete the set. The beta Deployments API of the Claude API calls this union `BetaManagedAgentsDeploymentPausedReasonErrorObject`.